An engineering VP who hasn't written code in years is frustrated that senior developers resist AI tools. One of them told him, quietly, that it feels like losing what made him good at the job.

Asked for advice to engineering leaders in the Office Hours with Boris Cherny interview, DoorDash co-founder and CTO Andy Fang said leaders should use AI themselves. Doing so lets them encourage their teams, and it builds empathy for the anxiety or stress engineers may go through in changing how they work. Fang called it "kind of an identity crisis" for engineers tied to the craft of their code, which they have to let go of a little. The best way for a leader to understand this, he said, is to play with the tools personally and see both how powerful they are and how drastically the workflow needs to change.